`createSdkMcpServer()` servers placed in an agent's own `mcpServers` were deprecated in version 0.3.327 of the Claude Agent SDK for TypeScript. From that release, a Model Context Protocol (MCP) server of this kind in that position was ignored with a warning, while the other options still applied. The recommended move is to put the server in the top-level `mcpServers` option instead. That move has a side effect to keep in mind: it gives the main session the server's tools.